**Why a declined Claude Fable 5.2 request just ended with no retry**

A request to `claude-fable-5-2` that stops at a refusal, with no other model attempting it, shows the default behavior of the Claude Messages API. Automatic rescue requires an explicit opt-in, which developers are advised to make routinely. Once opted in, a policy decline causes the API to run the request again on another model before the call returns. The opt-in consists of the `fallbacks` body parameter plus its beta header. It cannot be used through the Batches API, which rejects it, or on Vertex AI, Microsoft Foundry and Amazon Bedrock.